**What the tool search tool searches**

The Claude API's tool search tool, available on Claude 4.5 and later models, lets Claude find tools in a catalog without loading every definition into context. Its regex variant (`tool_search_tool_regex_20251119`) and its BM25 variant (`tool_search_tool_bm25_20251119`) cover the same four kinds of text in each tool definition:

- the tool name
- the tool description
- the argument names
- the argument descriptions

The variants differ in query format, with Python regex patterns for one and natural language for the other, while the searched fields are identical.